**Coming from another language: how do I send one question to Claude in C# and print just the words of the reply?**

Using the Anthropic C# SDK, await `client.Messages.Create` with a `MessageCreateParams` object from `Anthropic.Models.Messages`. It sets `Model`, `MaxTokens` and `Messages`, and your question goes in a `UserMessageParam`, which represents a user turn.

```csharp
using Anthropic;
using Anthropic.Models.Messages;

AnthropicClient client = new();

var response = await client.Messages.Create(new MessageCreateParams
{
    Model = "claude-opus-5-6",
    MaxTokens = 16000,
    Messages = [new UserMessageParam { Content = "Name three rivers in Europe." }]
});

foreach (var text in response.Content.Select(b => b.Value).OfType<TextBlock>())
    Console.WriteLine(text.Text);
```

The reply arrives as content blocks rather than one string. `.Value` unwraps each block, `OfType<TextBlock>()` keeps the text ones, and `.Text` holds the words. The LINQ calls rely on `System.Linq`, covered by `ImplicitUsings`.